# Which numbers carry over from Claude Fable 5 to Claude Fable 5.2?

A production service collects figures over time: unit prices, throughput ceilings, a preferred effort level, typical latency. An upgrade from `claude-fable-5` to `claude-fable-5-2` calls for revisiting each of them. Some can be looked up, and others have to be measured.

## Figures to look up

List prices fall. Claude Fable 5.2 costs $8 USD per million input tokens, where Claude Fable 5 costs $10 USD. Output is $40 USD per million tokens rather than $50 USD, and prompt cache reads are $0.20 USD per million rather than $1 USD.

Rate limits need a fresh check. Claude Fable 5 and Claude Fable 5.1 draw on one shared limit, and Claude Fable 5.2 has a separate one. Look at it before production traffic switches over.

## An arrangement that stays behind

Priority Tier supports Claude Fable 5 but not Claude Fable 5.2. An organization holding a Priority Tier commitment can't count it toward the newer model and has to plan that capacity separately.

## Figures to measure

The effort parameter controls how deeply Claude Fable 5.2 thinks. An effort sweep, which compares effort levels on your own evals, should be repeated on the new model instead of reusing the Claude Fable 5 result. Cost and latency then get new baselines. The price list gives the rate per token, while the measurement shows what your workload actually spends.

Instructions are part of the same pass. Review the system prompts, skills and other instructions you bring along, since they may have been designed for earlier models.